A live sports commentary helper on `claude-sonnet-5-6` rewrites the score in its system prompt every turn. Its developer avoids Claude API 400 errors by setting `thinking.block_binding.prefix_mismatch_behavior` to `"drop_block"`, with the beta header `anthropic-beta: thinking-binding-controls-2026-08-01`. This preserved thinking setting drops thinking that a change to earlier content invalidated.

How much is lost depends on how often things change. After a one-time change that invalidates thinking 1 and 2, each later request drops those two blocks. Thinking 3, 4 and 5, produced since, are kept on the requests that follow.

The commentary helper changes something on every turn, so every turn loses the thinking from earlier turns and the cost increase repeats. The developer should run evals on this workload before relying on `"drop_block"`. Sending each new score at the end of the conversation removes the change itself.